Multi-server requests and image results are two capabilities of the MCP connector, the beta Claude Platform feature for reaching remote Model Context Protocol (MCP) servers from the Messages API. A single request may connect to several MCP servers at once. The connector can also get images from MCP tools, with charts and screenshots as typical examples.